One failing Bash command used to cancel the other calls that were sent in the same batch in Claude Code. Version 2.1.161 ended that: every tool in a batch reports its own result, independent of the rest, even when a Bash command among them fails. The changelog lists this change under the heading of parallel tool calls.